**Running a plain shell command in the background with Claude Code**

Background work in Claude Code doesn't have to be a Claude session. A shell command such as `pytest -x` can run in its place as a background job backed by a PTY (pseudo-terminal). Launching it from the shell takes two CLI flags: `--bg` for the background launch and `--exec` for the command itself, giving `claude --bg --exec 'pytest -x'`.